Four teams at an online language-tutoring company keep notes on their BigQuery datasets, and a developer needs a folder layout that lets Claude find the right notes. An Agent Skill organized by domain suits this. A Skill is a directory whose `SKILL.md` file Claude reads when the Skill becomes relevant; here that file supplies overview and navigation, and a `reference/` folder holds one file per domain:

```
bigquery-skill/
  SKILL.md
  reference/
    finance.md
    sales.md
    product.md
    marketing.md
```

Inside `SKILL.md`, every link comes with a few words on what the file covers:

```markdown
## Available datasets

**Finance**: Revenue, ARR, billing → See [reference/finance.md](reference/finance.md)
**Sales**: Opportunities, pipeline, accounts → See [reference/sales.md](reference/sales.md)
**Product**: API usage, features, adoption → See [reference/product.md](reference/product.md)
**Marketing**: Campaigns, attribution, email → See [reference/marketing.md](reference/marketing.md)
```

With this layout, a question on feature adoption points to `reference/product.md`, and the other three files do not need to enter the context.